Desk assignment endpoints in Zoom Workspaces have three granular OAuth scopes. Set a desk assignment takes `workspace:write:assignment:admin`, Delete a desk assignment takes `workspace:delete:assignment:admin`, and Get a desk assignment takes `workspace:read:assignment` or `workspace:read:assignment:admin`. The Zoom plugin's granular-scopes reference in Anthropic's knowledge-work-plugins repository also lists `workspace:read:usage` or `workspace:read:usage:admin` for Get a location's hot desk usage, and `workspace:read:qr:admin` for Get a workspace QR code.